**Attaching an encryption key to a Claude workspace is a one-way step**

Consider the exit before you attach an encryption key to a workspace, since the attachment can't be reversed. From then on, `terraform destroy` with the Anthropic Terraform provider won't delete the key's configuration, whether the workspace is active or archived. Deletion works only for a key that no workspace uses. What stays available is letting Terraform stop managing the key, through a `removed` block that includes `lifecycle { destroy = false }`. The resource affected is `anthropic_external_key`.